An administrator may want one Claude Code mod's hooks on events like `prompt.section` or `classic.Stop` to fire without dropping the built-in guard for all the others. The cost is reach: everybody who gets the same managed settings has the mod switched on. There is also a pitfall, because a `prependPlugins` list that names the mod but omits `sec-default@builtin` removes the guard. The method is to install the mod, a plugin that executes code in Claude Code, through managed settings so that it counts as the organization's own.